The outside counsel briefing is the audience summary that the internal-investigation skill in Anthropic's employment-legal plugin (claude-for-legal repository) uses when a matter is handed off for litigation or deeper review. It gives full context including legal exposure analysis, lists open evidentiary threads, identifies credibility issues that remain contested, and names the documents that would be most significant in litigation. It opens with the plugin's work-product header, which varies with the user's role.